**The user profile ID in a customer-held EFS setup**

A platform that serves its own customers through the Claude API can use Enterprise Frontier Safeguards (EFS) with a bucket and key that the customer holds. The customer's user profile ID, a value such as `uprof_011CZkZCu8hGbp5mYRQgUmz9`, turns up at three points in that arrangement.

The first is the linked workspace, which is a workspace tied to exactly one customer's user profile. One warning applies to it: when the customer uses a key, the workspace must carry no request until that key is attached. Test requests fall under the same rule.

The second is the creation of the Amazon S3 bucket. The customer runs only the file from the Create in AWS step of the **Connect storage** dialog box. The commands in that step arrive already filled in with the customer's user profile ID and the platform's organization ID.

The third is lookup. Once buckets are registered, the platform finds them through the Admin API, where they go by the name External Storage. The call is `GET /v1/organizations/external_storage`, made with an Admin API credential, and the `user_profile_ids[]` query parameter narrows the result to particular customers. That parameter accepts at most 10 IDs. It can also select storage that belongs to no customer profile: an empty entry in the filter matches storage that the platform's own organization holds.